**Surely the user's next message has to queue until the pending tool call returns?**
*That's how I've always built it: lock the input box until the tool is done.*

With async tools on the Claude Messages API, you don't need that lock. An async call is one that your application first answers with a `tool_result` block whose `status` is `"running"`. While the tool keeps running, a supported model such as Claude Sonnet 5.5 can do three things: call your other tools, tell the user what's happening, and answer the user's next message. Suppose a job on another system is in progress and the user asks an unrelated question. Claude can reply to it, and the job's call stays open until you send its outcome.